**`onSubSessionUserHelpRequest` and `onSubSessionUserHelpRequestResult`**

`onSubSessionUserHelpRequest` and `onSubSessionUserHelpRequestResult` are the two `IZoomVideoSDKDelegate` callbacks in the Zoom Video SDK for Windows that deal with help requests from subsessions (breakout rooms). The first is called when a help request is received from a subsession and supplies an `ISubSessionUserHelpRequestHandler*`. The second is called with the result of a help request, given as a `ZoomVideoSDKUserHelpRequestResult`.

```cpp
void onSubSessionUserHelpRequest(ISubSessionUserHelpRequestHandler* pHandler) override {
    // Called when receiving help request from subsession
}

void onSubSessionUserHelpRequestResult(ZoomVideoSDKUserHelpRequestResult eResult) override {
    // Called with help request result
}
```